**Q: Can I label an uploaded document and turn on citations when I reference it in a Claude message? Are those fields mandatory?**

Both are supported and both are optional. A `document` content block that points to a Claude Files API file by `file_id` accepts a `"title"` and a `"citations"` setting. Setting `"citations": {"enabled": True}` enables citations. In Python (Anthropic SDK 0.124.0 or later):

```python
import anthropic
from pathlib import Path

client = anthropic.Anthropic()
uploaded = client.files.upload(file=Path("report.pdf"))

document_block = {
    "type": "document",
    "source": {"type": "file", "file_id": uploaded.id},
    "title": "Q4 Report",
    "citations": {"enabled": True},
}
```

Both keys sit beside `"source"` in the block. Place `document_block` in a user message's content list in `client.messages.create`, for example with `model="claude-opus-5-6"`.